**Q: How should I word a request for a leadership decision in a status report? I'm using the Operations plugin from Anthropic's knowledge-work-plugins repo.**

The plugin's status-report skill offers a tip for this: make decisions easy. For each decision you need, it says to provide both context and a recommendation. In practice, you explain why the decision matters and then state what you think leadership should do. The Decisions Needed table in the `/status-report` template has a column for each of these, Context and Recommended Action, next to the decision itself and its deadline. The advice applies to every decision in the report, so a report with three open decisions carries context and a recommendation for all three.